Priya wants to commit her team's list of MCP servers to a shared repository, and she has been blanking out tokens by hand before every push. With the MCP Inspector, most of that scrubbing is unnecessary. The Inspector keeps credentials out of `mcp.json`, `client.json` and `oauth.json` and puts them in a separate secret store, so sharing, committing or syncing those three files does not leak them.

One field still needs her attention before she commits. The `headers` of a server entry are not moved to the secret store. The MCP Inspector saves them in `mcp.json` exactly as written, so a header such as `"X-Tenant": "acme"` appears in the file, and so does any header that carries a credential. Priya should read through each server's `headers` object before she pushes the file.